On her first day at an insurance brokerage, a new hire is told that Claude already has the company's workflows and one from her mentor, but she can't tell where each lives. These workflows are skills, and on Team and Enterprise plans the skills list has three sections.

Personal skills holds skills she has created or uploaded herself.

Shared with you holds skills that colleagues shared, including her mentor's. These stay off until she turns them on, although on Enterprise plans some arrive already turned on.

Organization skills covers skills published to the organization and skills that the owner has provisioned. She installs these from the directory rather than enabling them from the list.